`display_name` is an optional String argument of the `anthropic_skill` resource in the Anthropic Terraform provider. It is a single-line label for the Claude skill, at most 255 characters long. When it is omitted, it defaults to the `name` in the skill's `SKILL.md` file. Changing it replaces the skill, and that replacement deletes every published version.

```terraform
display_name = "House SQL style"
```